**SKILL.md length**

SKILL.md is the file that documents a custom skill for Claude, a package of specialized expertise that you create for your organization. The Claude Cookbook asks that it be comprehensive yet concise. In the Cookbook's recommended directory structure, SKILL.md is kept under 5,000 tokens. Additional documentation has a separate place in that structure, a file named REFERENCE.md in the same skill folder.